# Annotated trace: four tab calls and the text Claude reads

This trace follows an application that declared `browser_toolset_20260801`, the browser use tool, in a Messages API request to `claude-sonnet-5-5`. The tool is a client toolset, so the application's executor (its own browser automation code) performs each call. The tool isn't currently available in Claude Managed Agents.

The executor keeps the authoritative record of which tabs exist and reports it in a `browser_state` content block. Claude never sees that JSON, because the API converts it into text. For the four tab management members below, a successful `tool_result` holds one `browser_state` block and nothing else: no text and no image.

**1. `list_tabs`.** One tab is open, and Claude reads:

```text
Available tabs:
  • tab_id t1: "Documentation" (https://example.com/docs) (current)
```

Each tab line has a two-space indent, and only the active tab gets `(current)`. An empty `tabs` array would have produced `No tabs available`.

**2. `new_tab`.** The `input` is empty. The executor opens and activates a tab, then returns a result with `"toolset_name": "browser"` and this block:

```json
{
  "type": "browser_state",
  "tabs": [
    { "tab_id": "t1", "title": "Documentation", "url": "https://example.com/docs" },
    { "tab_id": "t2", "title": "", "url": "about:blank", "active": true }
  ],
  "state_changes": [{ "type": "tab_opened", "tab_id": "t2" }]
}
```

Exactly one `tab_opened` entry is required, and it must name the active tab. The `url` is the address at opening, even if a redirect follows; later results carry the then-current URL. From the active entry the API writes `Created new tab with tab_id: t2, URL: about:blank. It is now the current tab.`

**3. `switch_tab` with `tab_id` `t1`.** Claude reads `Switched to tab t1`.

**4. `close_tab` with `tab_id` `t2`.** Claude reads `Closed tab t2`. In steps 3 and 4 the identifier comes from the call's `input.tab_id`.

Had any of these calls failed, the result would carry plain error text and `is_error: true`, without the block.